Whenever a construction firm opens a new project team, someone clicks through settings to give that group the site-planning add-on for Claude, then removes access at handover. A developer wants a bot to do both steps and occasionally roll back a bad release.

The Plugins API does this with an Enterprise Admin API key scoped to `write:plugins`. That scope covers all of its `POST` and `DELETE` endpoints: creating a plugin or a version, changing the served version, deleting a plugin, setting and removing installation settings (who can use a plugin), and setting a marketplace's default. Marketplace validation is included as well.

```text
POST   /v1/organizations/plugins/{plugin_id}/installation_settings/{target}
DELETE /v1/organizations/plugins/{plugin_id}/installation_settings/{target}
```

Reads are not part of `write:plugins`, so the bot cannot list plugins or view current settings with that scope alone. Only Claude Enterprise organizations have this API; Claude Console organizations and those with HIPAA readiness enabled do not.